Six weeks of legacy code analysis became about two and a half days at PwC, by the account that partner Ussama Baggili gave Anthropic. The time had gone into discovery work: gathering documentation and reviewing it manually, interviewing stakeholders, going over findings, iterating on interim deliverables and shaping a recommendation. Most of those activities, he said, can be performed by the agent that PwC uses for these engagements, Claude Code.